# Four Applications of Agentic Coding Compared

Anthropic's article "How to scale agentic coding across your engineering organization" lists four common applications of agentic coding tools, meaning tools that grasp broader context and handle multi-step tasks. Each one involves different people, and each comes with a qualification.

| Application | Who uses it | What they do | Qualification |
|---|---|---|---|
| Legacy system modernization | Development teams | Migrate older codebases to current platforms | Careful oversight and testing are still required to preserve business logic correctly |
| Faster onboarding | New engineers | Query the codebase directly about architecture, dependencies and implementation patterns | It complements traditional documentation |
| Incident response assistance | SRE and DevOps teams | Build agents that help diagnose and address common operational issues | Human oversight remains important for complex problems |
| Broader technical participation | Product managers and designers | Explore codebase constraints while writing requirements; create working prototypes from mockups | It doesn't replace engineering work |

The benefits that the article claims also differ by row. For modernization, projects that might have taken years can move faster. For onboarding, the gain is a shorter wait before new hires contribute meaningfully. In operations, routine incidents can often be handled with less manual intervention. The last row is the one in which the users come from outside engineering roles, and its benefit is more informed collaboration across functions.

Anthropic calls these four uses starting points and says they are not the exhaustive possibilities for agentic coding.